**Travelers case study: time to merge code**

Anthropic's case study on Travelers, "Deepening risk expertise through AI," reports a 50% reduction in time to merge code as one of its results. Merging here refers to bringing code that teams have written into Travelers' environment. The 50% figure sits in the results list alongside the count of nearly 25,000 Travelers employees who have Claude assistants.